A developer porting a gardening-advice bot to Claude Fable 5.1 has a helper that always puts the bot's persona as the first item in the message list. The same helper sometimes attaches a climate-zone map image to app instructions.

Both habits clash with the Claude API's rules for mid-conversation system messages, the `role: "system"` entries inside `messages[]`. Such an entry cannot be `messages[0]`, because the initial prompt belongs in the top-level `system` parameter. Its content is also text-only, so the map cannot ride along in it.

```json
"system": [{"type": "text", "text": "You are a gardening advisor."}],
"messages": [
  {"role": "user", "content": "When do I plant garlic?"},
  {"role": "system", "content": "The user gardens in a cold climate."}
]
```

The persona moves to the top, and the later instruction states the climate in words. Claude Fable 5.1 supports this with no beta header, depending on platform.